**Tuning spend versus answer quality from C#**

A team that wants to control how cost and quality trade off in its Claude API calls can do so with two initializer lines in the C# SDK. One line turns on adaptive thinking, and the other states an effort level, which can be changed among low, medium, high and max as needs shift. The types involved are `ThinkingConfigAdaptive`, assigned to `Thinking`, and the `Effort` enum, assigned within `OutputConfig`.

```csharp
OutputConfig = new OutputConfig { Effort = Effort.High },
Thinking = new ThinkingConfigAdaptive(),
```